**Okay, my Java code can see that the Managed Agents session is waiting for a yes or no on a tool call. What do I actually send back, and which ID goes in it?**

Send a user tool confirmation event. With the Anthropic Java SDK, build `BetaManagedAgentsUserToolConfirmationEventParams` (from `com.anthropic.models.beta.sessions.events`), set `toolUseId` to the `id()` of the tool-use event that paused, and choose a result:

```java
var call = event.asAgentToolUse();
client.beta().sessions().events().send(session.id(), EventSendParams.builder()
    .addEvent(BetaManagedAgentsUserToolConfirmationEventParams.builder()
        .toolUseId(call.id())
        .result(BetaManagedAgentsUserToolConfirmationEventParams.Result.ALLOW)
        .build())
    .build());
```

To refuse the call, pass `BetaManagedAgentsUserToolConfirmationEventParams.Result.DENY` instead. The session ID is the first argument of `send`, the same method that delivers user messages to a Claude Managed Agents session.